Suppose a Claude API harness rewrites a state note at the end of the conversation on every turn, or adds a reminder and removes it on the next request. On a model with preserved thinking, such as Claude Fable 5.2, later `thinking` blocks then no longer match the conversation behind them. Adding new content while leaving sent content alone solves it, so fresh state goes in as new turns. These causes, along with mid-conversation tool set changes and rebuilt descriptions or schemas for a same-name tool, are ranked tier 2 (fixable).